**We're moving a C# workload from the Claude API to Bedrock. Our requests set `Fallbacks` with the `server-side-fallback-2026-07-01` beta. Can I carry that over as is?**

Plan on changing it. Server-side refusal fallback, in which another model serves a declined request within the same call, comes in a `"default"` form and an array form. Both are documented only for the Claude API and Claude Models on Google Cloud (Anthropic managed).

On other platforms, the Anthropic C# SDK provides `BetaRefusalFallbackHandler` in the `Anthropic.Helpers` namespace. Set it in `Handlers` on your platform's client. The shape, shown on `AnthropicClient`, is:

```csharp
new AnthropicClient {
    Handlers = [new BetaRefusalFallbackHandler { Fallbacks = [new("claude-opus-4-8")] }]
}
```

For Bedrock, the client class is `AnthropicBedrockMantleClient` from the separate `Anthropic.Bedrock` NuGet package.